A film festival's scheduling agent got a speed report saying the wait had dropped by a third. The programming director asked whether that meant the typical wait or the slowest ones, and whether it was time to the first words or to the finished schedule. The report didn't say.

A latency optimization report for a Claude API workload has a section, "What was assumed", placed after the results. It records:

- the scope of the work
- which wait and which percentile are measured
- the quality bar
- the cost limit
- the platform
- where and when the baseline was measured
- which documentation pages were opened, and when

The second item answers both of the director's questions. The baseline's place and time matter because latency varies with traffic load and time of day.